After a successful demo, the product manager of a customer-support assistant suggests leaving exhaustive parallel research on for every conversation, including order-status questions. The developer is asked whether there is a downside.

There is: cost. An orchestration mode on the Claude API is a session switch under which the model fans substantive tasks out to parallel subagents by default. Each subagent is its own conversation, and one request can spawn many of them, so token usage multiplies. Anthropic's Python example, running `claude-opus-5-6` at `xhigh` effort, allows up to 200 subtasks in a single call to its Workflow orchestration tool.

The mode should be kept for work that justifies the spend. The developer might enable it when staff investigate a complicated recurring defect, then send the exit notice so the tool returns to per-request opt-in. The switch uses mid-conversation system messages, available on supported models and platforms.